Someone who wants financial fundamental data and key performance indicators (KPIs) available inside Claude, with hyperlinks attached, can find a connector for that purpose on the Claude marketplace at claude.com. The connector is called Daloopa. Its marketplace page offers the option to add it to Claude and describes its offering as financial fundamentals and KPIs that come with links.